**Q: Building a request by hand for Claude Models on Google Cloud (Anthropic managed). If there's no workspace header, how does the server know my workspace?**

From the URL, which contains the workspace ID. That's why a raw HTTP request omits the `anthropic-workspace-id` header. Leave out `x-api-key` too, because this platform has no API keys. Authentication is a Google access token sent as a bearer token:

```
Authorization: Bearer <Google access token>
```

Take the URL itself from the platform's docs page, since it differs from the Claude API's URL. The request bodies, streaming, responses and the `anthropic-version` and `anthropic-beta` headers are the same as the Claude API's. All of this concerns raw HTTP only. In SDK code the client builds the endpoint, and you never write it by hand.